**Q: The shortlist in our Claude API cost report has a model downgrade at the top. So that's the first thing we ship, right?**

No. The shortlist of cost levers in a `/claude-api cost-optimize` report is sorted by how much each one could save at most, and it carries the caption "ranked by savings ceiling, not application order" precisely so that nobody reads it as the sequence of diffs.

The sequence appears in the report's proposed changes, which are numbered differently: free wins first (changes like prompt caching that cut cost without lowering output quality), then effort and budgets, then model choice. A model change can therefore head the shortlist and still be the last diff you apply.